For a crossword construction tool, a developer swaps Claude Sonnet 5.6 for Claude Fable 5.2 on the Claude API by changing only the model name. She assumes every other setting carries over, since her requests never say how hard the model should think.

One unset value does change. The effort parameter, which steers the depth of adaptive thinking, defaults to `high` on Claude Fable 5.2. On Claude Sonnet 5.6, Claude Opus 5.6, and Claude Haiku 5.5 the default is `medium`. A comparison at equal effort therefore needs the value set explicitly.

The budget changes too. Claude Fable 5.2 is priced at $8 input / $40 output per million tokens, four times the $2 / $10 base price of Sonnet 5.6. It has Moderate comparative latency, adaptive thinking that is always on, and a reliable knowledge cutoff of June 2026.